MSApps Mac Agent Hygiene, a Claude marketplace plugin for Macs that run Claude Code agents, clears regenerable caches, meaning cached data that can be rebuilt after it is removed. Its listing names three kinds of cache that it clears: Xcode DerivedData, leftover plugin clones and browser-profile caches. Clearing them is part of how the plugin keeps the Mac's disk from filling.